No consult has been cut off yet in a database query-tuning agent, but its developer wants to know how much headroom is left before lowering the planning model's limit. Counting characters in the visible advice would miss part of the total, since the limit includes thinking.

The response's usage data has the answer. With the Claude API advisor tool (`advisor_20260301`, beta), an executor model consults an advisor model, and `max_tokens` on the tool definition caps the advisor's thinking plus text per call. Look in `usage.iterations` for the `advisor_message` entry that corresponds to a call and read its `output_tokens`.

Compare that number with the cap, one call at a time, because the cap applies independently to each. An entry showing 800 against a cap of 2048 has ample room. The cap cannot go below 1024.